**Q: I ran the incident in Part 2 of Ship Your First Managed Agent, opened a fresh session with the same three pages, and it did everything over again. That's expected at this stage, isn't it?**

Yes, and the workshop asks you to try it on purpose. Before memory stores are added, sessions share nothing with each other. A new session handed the same three on-call pages starts from zero and repeats all the work that the earlier session did. Anthropic's workshop places this step at the end of Part 2, the multiagent part, and Part 3 fixes it by adding memory stores on Claude Managed Agents.